**Post-incident review: a delegated agent's tool name stopped a reporting job**

*Summary.* A nightly reporting job on Claude Managed Agents (beta) could not start. Each attempt to create a session returned a 400 error, although a session opened earlier in the day kept working.

*Investigation.* The engineer on duty read the coordinating agent's `tools` and found nothing unusual. The cause was one level down. An agent listed in `predefined_agents` under `subagents` carried an older custom tool, an operation run by the team's own code, named `ant__fetch_rows`.

*Why it failed.* When a session is created, an `ant__`-prefixed custom tool in any of three places gets it refused with a 400 error:

1. The session's own agent, after any overrides are applied.
2. An agent in the `predefined_agents` list of `subagents`.
3. An agent in the `predefined_agents` list of `workflows`.

The list is called `predefinedAgents` in the Java and PHP SDKs and `PredefinedAgents` in C# and Go. Sessions that already exist are not affected, which explains the healthy daytime session.

*Repair.* An agent holding such a tool accepts an update only when the update sends `tools` (`Tools` in C# and Go) without that name. The rename therefore had to be part of the very next update to the delegated agent.

*Choosing the new name.* The first suggestion, `read`, was dropped because new custom tools cannot take a built-in tool's name (`bash`, `read`, `write`, `edit`, `glob`, `grep`, `web_fetch`, `web_search`), nor start with `mcp__` or `ant__`; such a request returns a 400 error. The team picked `db_query`. Its tools span a database and a file store, and prefixing each name with its resource, as in `db_query` and `storage_read`, keeps tool selection unambiguous as more tools are added.